Switching an application from Amazon Bedrock to Microsoft Foundry, or from the Claude API to Claude Platform on AWS, does not take away Claude's ability to request shell commands. The same is true on Amazon Bedrock (bedrock-runtime) and on Claude Models on Google Cloud, whether Anthropic managed or Google managed. On each of these platforms, all models offer the capability through the Messages API (`/v1/messages`), where it is the bash tool, named `bash`.